`unmapped.action` holds an unchanged copy of the `action` field when an Anthropic Compliance API `org_security_control_attestation_updated` activity is mapped to the Open Cybersecurity Schema Framework (OCSF) 1.6.0. The copy is needed because `action` also sets `activity_id`, and two of its values, `changed` and `renewed`, both produce `activity_id` `3` (Update).

```json
{
  "activity_id": 3,
  "unmapped": { "action": "renewed" }
}
```